Client data and personal client context used to be fragmented across systems, one executive said when Anthropic announced Claude for Financial Advisors, and the expanded Claude–Zocks collaboration joins them. In his view, good financial advice depends on knowing what is going on in a client's life and not only in their accounts, and enterprise firms gain more flexibility to shape AI workflows to their advisors' ways of working. The speaker was Zocks CEO and Co-founder Mark Gilbert.